**Q: So my Outcomes grader finally finds problems, but now it keeps nitpicking style and flagging things that were broken before the agent started. How do I calm it down?**

Add a no-fire list to the rubric, meaning an explicit statement of what the grader should ignore. In Claude Managed Agents Outcomes (beta), the rubric is the only lever you have on the grader agent. The Claude Cookbook Outcomes guide (May 3, 2026), whose example defaults to `claude-sonnet-5-5`, warns that without such a list the grader thrashes on style nits, pre-existing issues and scope creep. Spell out what is out of bounds, and also instruct the grader to self-check each finding before raising it.